Message threads (`thread` on the Claude API's `/v1/messages` endpoint) are not eligible for zero data retention (ZDR), yet using them has no effect on an organization's use of other ZDR-eligible features. One interaction needs attention. Async tools, meaning the wait tool or `status: "running"` tool results, are ZDR eligible on their own, but when they run on a thread, the thread's retention applies to the whole conversation, those running calls included.